**A teammate suggested we "go wide" for one round of tuning our Claude app against its eval. What would that involve, and what has to be true first?**

Your teammate is describing a breadth pass. It is a one-shot round in eval hill-climbing: you draft minimal coverage for every uncovered dimension in parallel, then apply all the drafts at once.

Check two conditions after categorizing the remaining failures. First, the failures are spread over about a dozen dimensions, each contributing two failures or fewer. Second, none of those dimensions has any coverage in the artifact you are tuning. The second condition matters because content that exists but that the model never reached is a structural problem, which calls for reorganizing the artifact rather than adding more text.